A freelance content producer has a client project that needs still images, short video and audio. She has heard that different AI systems are stronger at different things, and she does not have the hours to compare them before each deliverable.

Runway says its agent makes that choice for her. According to Runway's listing on the Claude Marketplace, Runway Agent picks the best image, video and audio model for each job, "so you don't have to." A model here means the AI system that generates a given kind of output. The options are not limited to Runway's own: the listing says the agent chooses from Runway and other leading labs. Runway Agent is powered by Claude and sits at the center of the Runway Creative platform. On the producer's project, the selection for the stills, the video and the audio would each be the agent's decision.